How Claude acts during a Claude Managed Agents session depends on which model runs, what the system prompt says, and which tools, MCP servers and skills are available. The platform packages all of those choices into one configuration that can be reused and that carries a version. That package, which establishes both persona and capabilities, is called an agent. Claude Managed Agents is currently a beta feature.